While a supplier price comparison runs in the background, a restaurant ordering agent checks the walk-in inventory. The comparison finishes just as Claude's response asks for `check_stock`, and the chef has typed a note as well. Where does each piece go?

The comparison uses async tools on the Messages API, so it was answered earlier with `status: "running"` and its outcome is a late result. After a response with tool calls, the late result rides in the `user` message that answers those calls. All `tool_result` blocks come before any text, in any order among themselves:

```json
{
  "role": "user",
  "content": [
    { "type": "tool_result", "tool_use_id": "toolu_01", "content": "Job 3: supplier B is cheapest for flour." },
    { "type": "tool_result", "tool_use_id": "toolu_05", "content": "Flour: 2 sacks left." },
    { "type": "text", "text": "Skip the tomatoes this week." }
  ]
}
```

`toolu_01` is the comparison, and `toolu_05` is the stock check.